**I'm new to this and cleaning up our Bundle. If I remove the wrong credential, is there a way to restore it?**

There isn't. Deleting a Claude Tag Bundle credential is permanent and can't be undone. The way back is to add the credential again, and that takes your own copy of the secret, whether it's an API key, a password, or a private key. The Claude Tag API (beta, available to Claude Enterprise organizations only) won't supply it, because none of its responses contain the secret. Before deleting a credential you might want later, confirm that you have the secret stored somewhere else, such as a secrets manager.